**Q: I switch on `startup_failure_reason` in my Claude Agent SDK for TypeScript host. Which values did versions 0.3.331 and 0.3.334 add?**

Those two releases added four values to the field, which says why a start failed.

Version 0.3.331 added `sideload_flags_disabled`, for a start that the managed `disableSideloadFlags` setting refuses over a flag or launch option.

Version 0.3.334 added three more:

- `resume_target_not_found` is for the result that Claude Code writes when `--resume` finds no conversation to load.
- `consumer_terms_review_in_terminal` and `consumer_terms_accept_on_web` are for a start that ends because the updated Consumer Terms wait for an answer.

Add a case for each of the four if your switch was written before these versions.